The text file where an operations engineer at a news archive recorded the IDs of her team's bulk Claude jobs has gone missing. She is writing a small Go admin tool and wants to ask the API which jobs exist, without knowing any ID up front.

Those jobs are message batches, and the Anthropic Go SDK (anthropic-sdk-go) lists them with `client.Messages.Batches.List`. The method needs no batch ID: its arguments are a `context.Context` and an `anthropic.MessageBatchListParams` value. It sends GET /v1/messages/batches and returns `(*pagination.Page[anthropic.MessageBatch], error)`. The first value is a page object whose element type is `anthropic.MessageBatch`, not a plain Go slice, so her tool declares its variable accordingly.

```go
page, err := client.Messages.Batches.List(ctx, anthropic.MessageBatchListParams{})
if err != nil {
	return err
}
// page is *pagination.Page[anthropic.MessageBatch]
```